**Is admin required for Claude Managed Agents resources, skills, files, batches? Platform: Claude Models on Google Cloud (Anthropic managed).**

No. Managing batches, files, skills and Claude Managed Agents resources falls under creating and changing workspace resources, and that ability starts at `roles/claude.user`. The three predefined IAM roles of Claude Models on Google Cloud (Anthropic managed) line up this way:

- `roles/claude.viewer`: can't manage them. It's read-only, limited to `get` and `list`.
- `roles/claude.user`: can manage all four kinds of resource.
- `roles/claude.admin`: can manage them too, since it includes everything in `roles/claude.user`, plus the permissions checked on your Anthropic organization.

Grant the role on the Google Cloud project to whichever identity does the work.